Sunita directs engineering at a travel company and is preparing a quarterly review of Claude Code adoption. The dashboard lists usage figures but nothing about contributions. She also wonders why any figures exist, since her Claude for Enterprise organization arranged that Anthropic does not store developers' prompts and replies.

Both observations follow from how Claude Code Analytics relates to Zero Data Retention (ZDR), the name of that arrangement. Analytics stores no prompts or model responses. It does collect productivity metadata, such as account emails and usage statistics, and ZDR does not cover that data, which follows standard data retention policies.

The missing figures are also expected. Contribution metrics are not available for ZDR organizations, and their analytics dashboard shows usage metrics only. Sunita can build her review on the usage metrics that the dashboard does provide.